After a storage refactor, a bus-timetable planning tool on Claude Mythos 5.2 began losing most of its reasoning in long sessions. The new code reloads the model's reasoning rows sorted by route number and skips any row flagged as low value.

Both habits break preserved thinking, the Claude API check that validates each replayed `thinking` block on Claude Mythos 5.2. Removing a block from the middle of the history fails the block that follows the gap and every block after that one. Reordering blocks has the same effect. If a session has twelve blocks and the fourth is skipped, the fifth through twelfth all fail, so a single small omission costs most of the session.

The tool should reload blocks in their original order with no interior gaps. When it needs to send fewer, it can drop an unbroken run from the oldest end, the newest end, or both.